An IT administrator at a lender wants a checklist: which settings to switch on, screen by screen, in the one host application and cloud platform his company uses with the Model Context Protocol (MCP). He hopes the finance community group will write it for him.

The MCP Financial Services Interest Group (FSIG) does not produce that kind of material. Product-specific compliance guides, meaning step-by-step configuration for an individual host application, cloud platform or institution, are out of its scope. The reason is that such a guide is documentation for that product rather than protocol work. The administrator's checklist therefore belongs with the product's own documentation. If his setup reveals a constraint that other institutions share, that part does fit FSIG, which collects cross-institution use cases and documents common constraints.